**Running one saved workflow on different inputs**

Different issue numbers, target paths, research questions, or configuration objects can be handed to a saved Claude Code dynamic workflow when you invoke it, leaving its JavaScript script untouched between runs. A dynamic workflow is a script that coordinates many subagents. In this command, the value after the workflow's name is a JSON array that supports array methods inside the script:

```text
/triage-issues [1024, 1025, 1030]
```

That input travels through the `args` parameter and shows up as the global `args`. Leaving the input out makes the global `undefined`.